**A student with no budget and a presentation due**

Aisha, a second-year biology student, has to hand in a written summary, a short class presentation and a poster mockup. She uses Claude without paying and assumes that anything beyond plain chat replies needs a subscription.

Her Free plan covers all three pieces. On every Claude plan, Free included, a person can ask for an artifact, which is work Claude builds in a panel beside the conversation with its own page and link. Every plan can make Claude Docs, Claude Slides and Claude Design artifacts.

She can attach her lab notes and write, "Make a six-slide Claude Slides deck from these notes for my class," then ask for the summary as a Claude Doc and the poster in Claude Design. Claude Sheets (in beta), Claude Whiteboards (in beta) and Claude Data need a paid plan.